**Q: I spotted `{"role": "system", "content": "..."}` in the middle of `messages[]` in our codebase. What is that for?**

That is a mid-conversation system message, the Claude API's channel for operator instructions (those from your application, not the end user) that show up once a conversation is already running. Three cases are typical. One is a mode switch, such as "Terse mode enabled - keep responses under 40 words." Another is updated context, where something the model was told earlier has changed. The third is dynamically injected state from your app.

It has limits. The content is text-only, and it works only where both the model and the platform support it. Claude Opus 4.8 and Claude Fable 5.2 are among the supporting models; Claude Sonnet 5 is not.